"What you'd try next" is the item in a `/claude-api hillclimb` report that lists concrete levers still available for a Claude-powered app. It is offered proactively, without waiting for the user to ask whether more is possible. Typical entries note that `effort=medium` looked promising on latency but the prompt was not re-tuned for it, that the `summarize` tool description is still vague, or that the judge (the model grading the eval) could move to `claude-sonnet-5-6`. Ideas that seemed to need a bigger change than the target allowed belong here too.